On the wall of a print shop, a status light should show what the layout-checking agent is doing: green for busy, amber for waiting on staff, blue for retrying, red for over. The developer wants the light driven by pushed notifications.

Four session status webhooks in Claude Managed Agents (beta, header `managed-agents-2026-04-01`) map onto those colors. A session is one long-running interaction with the agent.

| Light | Webhook event | Trigger |
| --- | --- | --- |
| Green | `session.status_run_started` | Every transition to `running` |
| Amber | `session.status_idled` | The agent awaits input |
| Blue | `session.status_rescheduled` | Automatic retry after a transient error |
| Red | `session.status_terminated` | Unrecoverable error, or the session was archived |

Names copied from the session's event stream can be wrong here. The stream calls the first two `session.status_running` and `session.status_idle`, while the webhooks are `session.status_run_started` and `session.status_idled`.